To keep stored conversations tidy, a developer of a recipe chatbot wrote a cleanup function that deletes any content block with no text before the history goes back to the Claude API. Some of the blocks it removes are thinking blocks, which hold Claude's reasoning. They show empty text and a `signature` value, so they look like junk.

Those blocks are valid. On the Claude API, an empty thinking block counts as valid as long as it has a signature, and it should be sent back like any other block. Empty blocks are common, since many models default to the `"omitted"` display setting, which returns a signature and no text.

The cleanup function should leave thinking blocks alone. Each assistant turn goes back exactly as it came, because dropping a thinking block from a run of blocks can cause a 400 `invalid_request_error` saying that the blocks cannot be modified.